Kenji's pipeline marks a message "complete" whenever its text isn't flagged as shortened, and "too long" whenever it is. Then a two-line message turns up flagged, and the label makes no sense.

In a remote session transcript from the Compliance API, a `text` block has `truncated: true` for several reasons. The text may have exceeded the server maximum of approximately 1 MiB. It may be Claude Code's placeholder for content too large to store. Or, on a session returned as the messages of the user's chat (which happens for some products), part of the message may be left out: its files, the words before an edit, or wording an app added for the assistant.

Kenji's other label needs changing too, because `truncated: false` does not show that the text is all the assistant received.